The legal-hold skill in Anthropic's litigation-legal plugin (claude-for-legal repository) closes its default hold notice with terms on acknowledgment and duration. Each custodian, meaning a person told to preserve material, is asked to acknowledge receipt within three business days by reply, link or form. The notice then states: "This notice remains in effect until you receive written notice of its release. You may be asked to reaffirm compliance at periodic intervals."